**I keep seeing "RAG" mentioned for classification with Claude. What is actually being retrieved if I'm only picking a category?**

Labeled examples are what gets retrieved. In the Claude Cookbook guide "Classification with Claude" (published May 19, 2024), retrieval-augmented generation (RAG) starts by storing embeddings of the labeled training data in a vector database, which supports similarity searches. When a query arrives, a similarity search finds the training examples most relevant to it, and those examples go into the prompt.

For the guide's insurance classifier, which uses `claude-haiku-5-5` in Python, the pool is 68 labeled support tickets. A new ticket reaches the model together with similar tickets whose categories are already known. The retrieved examples give the model additional context and improve the accuracy of its classifications.